**Q: A colleague told me T-MSIS TAF can't simply be downloaded as a Medicaid claims benchmark for the fraud-detection skill. Is she correct?**

She is. REFERENCE-DATA.md, part of the fraud-detection skill in Anthropic's anthropics/healthcare repository, describes T-MSIS TAF as a claims benchmark that is not public. Access is gated by a DUA (data use agreement) through ResDAC. The document contrasts it with DQ Atlas, which holds quality metrics and is public. In the document's table of Medicaid pharmacy and utilization datasets, T-MSIS TAF has no detector assigned to it, unlike NADAC (detector D23) and State Drug Utilization Data (detector D16).